The server name check on Claude Opus 5.6 and Claude Sonnet 5.6 is an extra validation that the Claude Messages API applies to requests using the beta MCP connector. It covers Model Context Protocol (MCP) server names, including the ones in `mcp_tool_use` blocks that an application sends back. A name fails if it is empty, too long, or has an unsupported character, such as the colon in `localhost:8080`. The API then returns a 400 response with error code `mcp_server_name_invalid`, and the message gives the limits.